For a team archiving a vault credential through AWS, the region is part of the hostname and the workspace is named in a header. The `POST` goes to `https://aws-external-anthropic.$AWS_REGION.api.aws/v1/vaults/$VAULT_ID/credentials/$CREDENTIAL_ID/archive`, and three Anthropic headers accompany it:

```
anthropic-version: 2026-10-21
anthropic-beta: managed-agents-2026-04-01
anthropic-workspace-id: $ANTHROPIC_AWS_WORKSPACE_ID
```

That is the form the beta Archive a Credential call takes on Claude Platform on AWS.